**Q: I added `.RequireAuthorization()` to my C# MCP endpoint, so tokens without my `mcp:tools` scope get blocked now, yes?**

They don't. Called with no arguments, `RequireAuthorization()` lets through any valid token, whatever scopes it carries. To enforce a scope in an ASP.NET Core server built on the MCP C# SDK, define a named policy that splits the `scope` claim on spaces and looks for your scope, then pass the policy's name:

```csharp
builder.Services.AddAuthorizationBuilder()
    .AddPolicy("mcp:tools", policy => policy
        .RequireAuthenticatedUser()
        .RequireAssertion(context => context.User.FindAll("scope")
            .SelectMany(claim => claim.Value.Split(' '))
            .Contains("mcp:tools")));

var app = builder.Build();

app.UseAuthentication();
app.UseAuthorization();

app.MapMcp(mcpPath).RequireAuthorization("mcp:tools");
```

Here `mcpPath` is the path of your MCP URL, `/mcp` for `http://localhost:3000/mcp`. The `MapMcp` call comes after the two `Use` calls.